**When speed mode reached anthropic-sdk-java**

Speed mode gained support in Anthropic's Java SDK on 2026-02-07. A Java project pinned to 2.13.0 or anything older is on a build from before that support was added, even though 2.13.0 came out earlier in the same week. The version that introduced speed mode support was 2.14.0.